Keeping a Claude Code session running until a condition holds takes one line, with no hooks and no contract file. A separate fast model tests the stated condition at the end of each turn, and the session continues while it remains unmet. Behavior is the same interactively, under `claude -p` and in Remote Control, and the harness primitives from anthropics/cwc-long-running-agents are optional. The built-in command that does this is `/goal`:

```
/goal every feature in PROGRESS.md is implemented, committed, and its tests pass
```